Masking an environment variable in Claude Code's sandbox is only half of the setup. The real credential is put back into outbound requests by the sandbox proxy and nowhere else, so a `mask` entry in `sandbox.credentials.envVars` needs a companion setting that lets substitution happen. On a trusted plain-HTTP test network, that companion is `sandbox.credentials.allowPlaintextInject`. For TLS-terminated HTTPS traffic, the one to set is `sandbox.network.tlsTerminate`.